**Questions about identifying claude.ai projects before tagging them**

These answers concern finding project IDs for the project tag endpoints, a beta feature for tagging claude.ai projects.

*Why do several rows in my spend export say "Private project"?*
The CSV exported from the spend by project or tag page substitutes that label for the name of each project that isn't open to the whole organization. Projects open to everyone in the organization are not affected by this substitution.

*I want a list of all projects. Can I add the Compliance API scope to my tagging key?*
Keep them apart. The `read:compliance_user_data` scope grants read access to all chats, files, and projects in the organization, so it belongs on a separate key. Use that key for List projects and another for setting tags.

*An archived classic project appears in my list. Is the team finished with it?*
Not necessarily. An upgrade archives the classic project and creates a replacement in the new projects experience under a different ID. The endpoints accept both IDs, so a working classic ID doesn't tell you whether an upgrade took place.

*Can I look up the replacement's ID from the classic one?*
No field connects them. Read the ID from the upgraded project's claude.ai URL, between `/project/` and any question mark, or find it in the CSV export, the Claude Enterprise Analytics API, or the Compliance API.

*Should I still care about tags on the archived classic project?*
Yes, if older conversations matter to your reporting. Usage from chats and sessions begun before the upgrade is attributed to the classic project and its tags.